**Watching a Managed Agents session as a stream**

To follow a session in the Claude Managed Agents beta as a stream, a raw HTTP client opens a server-sent events (SSE) connection. Events such as `session.status_running`, `agent.message` and `session.status_idle` then arrive over it. The URL is the session's events path with `/stream` added at the end, requested by GET: `https://api.anthropic.com/v1/sessions/$SESSION_ID/events/stream`.

```bash
curl -N https://api.anthropic.com/v1/sessions/$SESSION_ID/events/stream \
  -H "Content-Type: application/json" \
  -H "x-api-key: $ANTHROPIC_API_KEY" \
  -H "anthropic-version: 2026-10-21" \
  -H "anthropic-beta: managed-agents-2026-04-01"
```